A homebrew batch-scaling app assembles Claude's streamed reply by hand. It creates an empty placeholder whenever a new piece begins and fills it from later fragments. Rarely, a piece is saved with nothing inside, and on one occasion the reader threw an error while appending to a text field that didn't exist.

Those pieces were `redacted_thinking` blocks, which the Claude API can return when part of the reasoning is redacted for safety. An ordinary `thinking` block opens empty and fills through deltas. A redacted block arrives whole in `content_block_start`, so that event's payload must be saved as it stands.

An estimated token count can follow it. That count is a beta feature, enabled by the `thinking-token-count-2026-05-13` header, which adds `estimated_tokens` to `thinking_delta` events. The reader has to allow for these events in a redacted block, which has no text field to append to.